**Giving a big repository more time**

Aisha, a game developer, keeps rerunning the same command in the hope that her studio's large plugin catalog will finish downloading. Each attempt ends with `Git clone timed out after 120s`.

Claude Code allows 120 seconds by default for cloning a plugin marketplace, the catalog it installs plugins from. For a large repository or a slow connection, she can raise that limit with the environment variable `CLAUDE_CODE_PLUGIN_GIT_TIMEOUT_MS`. The value is in milliseconds, so `300000` gives five minutes.

In Bash or Zsh:

```bash
export CLAUDE_CODE_PLUGIN_GIT_TIMEOUT_MS=300000
```

In PowerShell:

```powershell
$env:CLAUDE_CODE_PLUGIN_GIT_TIMEOUT_MS = "300000"
```

Aisha then retries the add or update in the same shell where she set the variable.